A Claude artifact, such as a slide deck or design open beside the chat, is changed as a whole by asking in the conversation. Typical requests are "Cut this to five slides" and "Restyle this in our design system." One caution applies to decks and designs that the user has already edited by hand: the request for a rework should tell Claude what to keep.